**Caching a growing conversation without placing breakpoints by hand**

For a Claude API conversation that lengthens turn by turn, one request parameter makes the API choose the cache position itself. A single breakpoint lands after the last cacheable block and moves forward as messages accumulate. The Python SDK loop below uses it for successive follow-up questions:

```python
for q in followups:
    messages.append({"role": "user", "content": q})
    r = client.messages.create(
        model=MODEL,
        max_tokens=512,
        system=SYSTEM_PROMPT,
        messages=messages,
        cache_control={"type": "ephemeral"},
    )
    messages.append({"role": "assistant", "content": r.content})
```

No saving results when the prefix differs between calls. This form of prompt caching is known as top-level auto caching.